The Zoom plugin's Flutter troubleshooting guide, part of a partner-built plugin for Claude, has an entry for media controls that appear inconsistent in a Zoom Video SDK app. It says to check permission states for camera, mic and, where needed, storage. Helper availability should be re-checked after a session reconnect. The guide also says to use event-driven status updates, not optimistic UI assumptions.